The Resources tab of a Claude Security Project holds the Project's threat model and its documents, and people with the Full role can edit them. Users supply context that the code cannot show, namely how the code is deployed, who can reach it, and which risks have been accepted, either as notes or as documents such as architecture docs. Claude keeps this information in the threat model and uses it when deciding what to flag and how to rate it. Claude Security is in beta for Claude Enterprise accounts.